Someone working in Claude who wants to look up a U.S. state's income, estate, or inheritance tax reference data, or to compare that data between states, can find a plugin for the job in the Claude marketplace (claude.com/marketplace/plugins). Its data is sourced, and the marketplace listing says that it is supplied with citations at the level of the individual field, along with verification receipts. The plugin is named AdvisorWorld Reference Data.